# Decision guide: how to get information to Claude Tag

Claude Tag in Slack builds memory in three ways: people tell it what to remember, it saves facts on its own as it works, and it can read past sessions in the channel. The right route depends on the kind of information, and some material belongs outside memory.

**A short rule that must always apply.** Save it explicitly, for example with "remember for this channel: reports go out as tables." Saved instructions should be short, because long entries crowd out everything else.

**A decision the channel just made.** Claude keeps notes on decisions like this while working. It decides for itself what to save, though, and may drop something said in passing. If the decision has to be permanent, say so in a "remember for this channel" message.

**A few details inside a document.** Attach the file and name what Claude should remember. What ends up in memory is those details, not the file.

**A runbook, style guide, or review checklist.** Put it in a repository Claude can read, or link it in the channel. Re-describing a long playbook in memory is the wrong fit. The documents that onboard a person to your team work as context for Claude in the same way.

**An account of what happened earlier.** Memory works best for stable facts, so don't turn it into a running log of events. Ask Claude to look back instead, and it lists the channel's earlier sessions and reads their transcripts. Full-text search across sessions isn't available, so give Claude a timeframe or a topic.